Leaving geography out of an agent's model configuration in Claude Managed Agents does not leave it undecided. The workspace fills the gap, and the agent's model requests run wherever the workspace's default inference geo points. To send one particular session somewhere else, a developer passes the override while creating that session. The parameter involved in both the agent-level pin and the session-level override is `inference_geo`, part of Claude Platform data residency.